Right after starting a run, a developer often wants its state and a way to inspect it. With Claude Managed Agents in TypeScript, the object that `client.beta.sessions.create` returns supplies `session.status` and `session.id`. The trace opens at `https://platform.claude.com/workspaces/default/agents/sessions/${session.id}`, with one adjustment: if the API key is not in the Default workspace, the path segment after `workspaces/` must be the workspace ID instead of `default`.